**Repeating a reminder without pruning the history**

A harness running Claude through a tool loop on the Messages API may want to say "the user hasn't heard from you in a while" again and again as tool results come in. The model should see just the latest reminder, while the message history remains intact with nothing removed. A message that renders for one turn and then carries no cost meets both needs. This form of mid-conversation system message is called a turn-scoped system message.